Disk or memory, the last two steps of giving Claude a file are identical in the beta Anthropic Rust SDK: upload it, then reference the returned ID in a message. Only the first step varies. This version starts from a string in memory:

```rust
let upload = Upload::from_bytes("Crabs walk sideways.", "notes.txt").content_type("text/plain");
let file = client.files().upload(upload).await?;
let document = DocumentBlockParam::from_file_id(&file.id);
```

For a PDF stored on disk, the first line becomes `let upload = Upload::from_path("report.pdf").await?.content_type("application/pdf");`, using `Upload::from_path()`.